The `/code-review` command of the Code Review Plugin, in Anthropic's claude-plugins-official repository, reviews pull requests and gives each issue it finds a confidence score from 0 to 100. Its README has a troubleshooting entry for reviews that flag issues that aren't real. The entry notes that the default threshold of 80 already filters most false positives. It then gives two pieces of advice: make CLAUDE.md, the repository's guideline file, more specific about what matters, and consider whether the flagged issue is actually valid.